A school librarian has the plugin that gives child-level picture explanations, but he isn't sure how to tell it which subject he wants. With the eli5 skill, part of the eli5 plugin in the GitHub repository anthropics/claude-plugins-community, he uses a slash command, which is a command that begins with a forward slash, and writes the topic right after it. The plugin's README gives this example:

```
/eli5 how does DNS work
```

The skill's file, SKILL.md, takes in the topic through its last line:

```
Topic: $ARGUMENTS
```

`$ARGUMENTS` stands for the topic that he supplies, which in the example is "how does DNS work". To get an explanation of a different subject, he keeps `/eli5` and changes the words that follow it.